After a marketplace has been set up in claude.ai, which is where Claude Enterprise marketplaces are created, linked to repositories, and deleted, a script can pick up the remaining work through the Plugins API. It first needs the marketplace's ID, found with `GET /v1/organizations/plugin_marketplaces`. Reading that marketplace's record uses `GET /v1/organizations/plugin_marketplaces/{marketplace_id}`. Choosing the default installation setting for the plugins in it, meaning the default for who can use them, uses `POST /v1/organizations/plugin_marketplaces/{marketplace_id}`.